The legacy `tasks.*` capability, declared under Model Context Protocol (MCP) version `2025-11-25`, selects the experimental tasks feature of that specification. According to SEP-2663 (created 2026-04-27), the client in this combination opts into task augmentation one request at a time, through the `task` parameter on `CallToolRequest`. The server uses `tasks/result`, `tasks/get` and `tasks/cancel`, plus `tasks/list` where it is supported. The newer Tasks extension, `io.modelcontextprotocol/tasks`, does not apply to this pairing of version and capability.